To help a form renderer, a developer of a restaurant menu digitizer added a custom keyword to her output schema. The API accepted the requests, so she assumed her backup model would cover refusals. Then a refusal came back with no second attempt.

Acceptance proves little here. Server-side fallback on Claude Platform (beta, header `server-side-fallback-2026-07-01`) can leave a refusal standing when the requested model accepts a schema that the API can't enforce on the fallback model. This applies to structured outputs and strict tool use, with or without streaming, when the requested or a fallback model is later than Claude 5.5.

A keyword that isn't part of JSON Schema is one cause. Another is exceeding the fallback model's schema limits, which are stricter on Claude 5.5 and earlier models. Because the API doesn't reject such requests up front, she should check the schema against each fallback model herself.